A genealogist has a parish register of several hundred pages in one PDF and wants to handle it in small pieces rather than all at once. Under memory management, the pdf skill's reference in Anthropic's anthropics/skills repository processes a large PDF in chunks with pypdf. The function `process_large_pdf` takes a `chunk_size` that defaults to 10 pages. It steps through the page count by that size, caps the end of each chunk with `min` so the last one stops at the final page, and creates a new `PdfWriter` for every chunk.

```python
from pypdf import PdfReader, PdfWriter

def process_large_pdf(pdf_path, chunk_size=10):
    reader = PdfReader(pdf_path)
    total_pages = len(reader.pages)

    for start_idx in range(0, total_pages, chunk_size):
        end_idx = min(start_idx + chunk_size, total_pages)
        writer = PdfWriter()

        for i in range(start_idx, end_idx):
            writer.add_page(reader.pages[i])

        with open(f"chunk_{start_idx//chunk_size}.pdf", "wb") as output:
            writer.write(output)
```

Each chunk is written to `chunk_{start_idx//chunk_size}.pdf`, so the first file is `chunk_0.pdf`.